Rafael inherits a Model Context Protocol (MCP) integration for a publishing house. It runs on protocol version `2025-11-25`, yet its opening exchange lists optional add-ons that he believed only newer versions had. He suspects that his predecessor invented a private hack.

What he found is common practice. The add-ons are MCP extensions, optional additions that define capabilities beyond the core protocol. Extensions became an official part of the protocol in version `2026-07-28`. Before that, many SDKs, clients and servers already negotiated them on `2025-11-25` and earlier during the `initialize` handshake, using `params.capabilities.extensions` in the request and `result.capabilities.extensions` in the response. One caveat matters for Rafael's maintenance work: on those earlier versions the `extensions` field is not part of the published schemas, and supporting it is not required for conformance, so a given peer or SDK may lack it.